# Decision guide: scopes for organizing a Zoom Mail mailbox

The file `skills/oauth/references/granular-scopes.md`, in the `partner-built/zoom-plugin` directory of Anthropic's knowledge-work-plugins GitHub repository, pairs Zoom API endpoints with granular OAuth scopes (per-endpoint permission names). In its Zoom Mail tables for Drafts, Labels and Messages, every endpoint shows a base scope alongside the same scope ending in `:admin`, such as `email:write:trash_msg` and `email:write:trash_msg:admin`. The choices below give base scopes.

**If the app moves email in and out of the trash,** it uses two `write` scopes. Moving an email to the TRASH folder is `email:write:trash_msg`, and moving it back out is `email:write:untrash_msg`.

**If the app acts on many emails at once,** the batch endpoints apply, and these are `write` scopes too. Batch delete is `email:write:batch_delete_msgs`, despite being a deletion, and batch modify is `email:write:batch_modify_msgs`.

**If the app manages labels,** the choice depends on the operation. Reading takes `email:read:list_labels` for the full list or `email:read:label` for one label. A new label takes `email:write:label`, and removal takes `email:delete:label`. Updating and patching are separate endpoints that share `email:update:label`.

**If the app tidies the draft folder,** it finds drafts with `email:read:list_drafts`, inspects one with `email:read:draft` and removes it with `email:delete:draft`.

**If the app also writes drafts,** three more scopes are relevant: `email:write:draft` to create, `email:update:draft` to revise and `email:write:send_draft` to send a draft out.